**How much noise is in a pass-rate score?**

About ±10 points of uncertainty comes with a pass/fail eval that runs 50 held-out cases twice each; halve the cases to 25 and it widens to around ±14. Anyone planning a split for hill-climbing a Claude-powered app can narrow that range by holding out more cases or by repeating each prompt more times. These figures are 95% confidence interval half-widths for a binary pass rate, estimated as roughly `1/sqrt(n·reps)` for `n` cases and `reps` repetitions.